**German replies regardless of input language (Python)**

A help desk that wants German answers no matter what language customers write in can state that rule outside the user's message. The Python SDK call below to Claude Opus 5.6 does so:

```python
client = anthropic.Anthropic()

message = client.messages.create(
    model="claude-opus-5-6",
    max_tokens=1024,
    system="Always respond in German, regardless of the language the user writes in.",
    messages=[{"role": "user", "content": "Where is my order?"}],
)
```

The question travels in `messages`, while the language rule goes in the Messages API's `system` parameter.